**Q: We swapped context editing for a thread-compatible substitute so that we could use Claude API message threads. Our recall scores were fine last month. Can we skip re-testing?**

No, run the eval again. A message thread lets calls after a conversation's first send only their new messages, and it can exclude a technique such as context editing or compaction that long conversations depend on. Whatever you use in that technique's place changes what the model reads.

Last month's scores describe how well details from earlier turns were recalled under context editing, with different content in front of the model. They don't carry over to the substitute. Check recall on the eval with the new setup in place, alongside your timing of the thread.